**Does Anthropic's plugin repo have anything on working with Zoom's AI meeting features?**

Yes. The knowledge-work-plugins repository that Anthropic publishes on GitHub has a `partner-built` folder, and the Zoom plugin inside it ships a use-case guide titled "AI Companion Integration". The file sits at `partner-built/zoom-plugin/skills/general/use-cases/ai-companion-integration.md`. Its subject is integrating with Zoom AI Companion, Zoom's set of AI-powered meeting features, to get meeting summaries, transcripts and related AI capabilities. The Zoom plugin as a whole is a Claude plugin for planning, building and debugging Zoom integrations, and this guide is the part that deals with AI Companion.